Ctrl+D, pressed while the input line is empty, detaches from `ant beta:sessions connect`, and Ctrl+C has the same effect. The command, from Anthropic's `ant` CLI, attaches a terminal to a Claude Managed Agents session. Detaching only disconnects the terminal: the session continues to run. Running the command again with the same session ID reloads the full history. Interrupting the running agent is a different action, bound to Esc, which sends `user.interrupt`.